The editor of a cooking magazine reviews recipe drafts with her writers through remarks left on each shared page, and open threads pile up before deadline. She asks whether an AI assistant could work with those remarks and threads as well as the drafts themselves.

When the drafts live as Notes in MeisterTask, the MeisterTask MCP server, which connects a MeisterTask workspace to an AI assistant once authorized, has tools for this. MeisterTask's listing in the Claude marketplace names six:

```
mt_notes_comments_create
mt_notes_comments_update
mt_notes_comments_delete
mt_notes_discussions_create
mt_notes_discussions_list
mt_notes_discussions_resolve
```

Three handle comments on notes, with create, update and delete actions. The other three handle discussions on notes, with create, list and resolve actions. For her backlog of open threads, `mt_notes_discussions_list` and `mt_notes_discussions_resolve` are the relevant pair.